**A resume that can't reach its remote session**

A network interruption or a server error can get in the way when Claude Code tries to restore phone or browser access for a resumed conversation. That restore happens with both `claude --continue` and `claude --resume`, using the Remote Control session the conversation recorded. Because the failure may be temporary, Claude Code doesn't know if the remote session is still there, and it prints `Couldn't reconnect to your Remote Control session. Retry, or start a fresh session without --resume.`